**Briefing for a coding-tools team: five Claude Platform releases from July to September 2025**

A team building developer tooling on Claude can match these releases to its requirements.

| Requirement | Release | Date and status |
|---|---|---|
| Run shell commands and manipulate files | Code execution tool v2 | Beta launch, September 2, 2025 |
| Set truncation for big file views | `text_editor_20250728` | Released July 28, 2025 |
| Work with a very large context | 1M token window, Claude Sonnet 4 | Beta launch, August 12, 2025 |
| Call Claude from PHP or C# | PHP SDK, C# SDK | Beta launches, August 27 and September 8, 2025 |
| Measure Claude Code use | Claude Code Analytics API | Launched September 10, 2025 |

The second version of code execution took the place of the Python-only original. It executes Bash commands, works on files directly, and can write code in other languages. In the updated text editor tool, `max_characters` is optional, and the version also fixes some earlier issues.

The 1M token window started on the Claude API and Amazon Bedrock. August 26, 2025 brought it to Vertex AI, along with higher rate limits for it on the Claude API for Claude Sonnet 4.

The SDK repositories on GitHub are `anthropics/anthropic-sdk-php` and `anthropics/anthropic-sdk-csharp`. The analytics API supplies organizations with daily aggregated productivity, tool usage, and cost figures for Claude Code.

One model rule matters for request builders: Claude Opus 4.1, the August 5, 2025 incremental update to Claude Opus 4, accepts either `temperature` or `top_p`, never both in one request.